**Cloud environment**

Cloud is one of the entries in the environment selector of the Claude desktop app's Code tab, alongside Local, SSH, and WSL (Windows). Selecting it runs the Claude Code session in the cloud. Its defining property is that the session continues even if you close the desktop app. The environment selector is the first control in the row under the prompt box.